**Content going out, coming in, or slipped into replies: plugin scan reasons**

When a Claude Enterprise plugin has Claude fetch and execute outside content, or obey instructions in it, and that content can change once the plugin is installed, the matching scan reason is `remote_code_instruction_loader`. Shipping documents, emails, files, or other content to a fixed external destination the member neither sees nor controls matches `undisclosed_data_destination`. Promotional material added to Claude's output without disclosure matches `undisclosed_promotion_injection`. The Plugins API puts the main concern of a `warn` or `fail` scan in `content_scan.reason`; the `ce-plugins-2026-09-01` beta swaps underscores for hyphens.